"Let Claude read everything in our organization, but change nothing" was the request handed to a developer at a hospital-bed manufacturer. He planned a single entry, `restwell/*`, in the read-only list.

That form doesn't belong there. In the Claude Tag API (beta, Claude Enterprise organizations only), a Bundle is the setup attached to Slack channels or workspaces, and its `read_only_repositories` list takes just one form: `owner/repo`, naming one repository on github.com. To grant reading without writing, he names each repository:

```json
{
  "read_only_repositories": ["restwell/motor-control", "restwell/manuals"]
}
```

The wildcard forms `owner/*` and `host/owner/*`, along with the GitHub Enterprise form `host/owner/repo`, are taken only by the write access list, `repositories`. Moving `restwell/*` to that list would grant write access, which is more than he was asked to give.